Uncommitted changes in a Git worktree are one case where Claude Desktop on third-party (3P) leaves the worktree after automatically deleting an idle Code session; a pinned session is another. Normally the worktree goes along with the session and its conversation, while the rest of a user-chosen working folder is untouched. From version 20.3155.0, a session can outlast the period if another session forked or started from it is in use or not yet idle that long, and older visited addresses from the built-in browser are cleared. The period is set by `codeSessionRetentionDays`.